**Why members normally get a plugin's newest version**

Out of the box, the version of a Claude Enterprise plugin that members are served normally tracks whichever version is newest. The Plugins API reports this unpinned state with a flag set to `false`, its default value. C# and Go SDK code reads the flag as `ServedVersionPinned`, and Java and PHP SDK code reads it as `servedVersionPinned`. In the API's JSON, the field is `served_version_pinned`.